Each time Amara, who looks after tooling at a news agency, calls Claude through Google Cloud (Anthropic managed), she prints an access token and pastes it into the command by hand. Now she has a vault credential to retire and would rather skip the pasting.

The Google Cloud example for the beta Archive a Credential endpoint obtains the token inline. It runs `gcloud auth application-default print-access-token` inside the `Authorization: Bearer` header, so the shell inserts the result. It also sends `Content-Length: 0`, `anthropic-version: 2026-10-21` and `anthropic-beta: managed-agents-2026-04-01`:

```bash
curl https://claude.googleapis.com/v1/projects/$ANTHROPIC_GOOGLE_CLOUD_PROJECT/locations/global/workspaces/$ANTHROPIC_GOOGLE_CLOUD_WORKSPACE_ID/invoke/v1/vaults/$VAULT_ID/credentials/$CREDENTIAL_ID/archive \
    -X POST \
    -H 'Content-Length: 0' \
    -H 'anthropic-version: 2026-10-21' \
    -H 'anthropic-beta: managed-agents-2026-04-01' \
    -H "Authorization: Bearer $(gcloud auth application-default print-access-token)"
```

The bearer value here comes from `gcloud`, whereas the `api.anthropic.com` example uses `$ANTHROPIC_API_KEY`.